**`ccpool_` IDs: permitted requests in the Claude Tag API**

A `ccpool_` ID identifies a self-hosted runner pool in `environment_id`, the Claude Tag setting for where sessions run. In the Claude Tag API (beta, Claude Enterprise organizations only), reading a Slack channel or workspace that's on a restricted pool, one that only some members may use, returns that pool's ID like any other. Resending the ID to the level that stores it makes no change to the environment. Putting a channel or workspace on a pool that every member may use is allowed.